A health-tech reporter assumes that regulated companies wait a long time before they can adopt new AI services, because of the paperwork a vendor must sign before handling health data. She wants to test that assumption against a real company.

The paperwork is the Business Associate Agreement (BAA), the contract HIPAA requires before a vendor can handle protected health information (PHI). Curative, an employer health insurer that builds agents on Claude, said that signing BAAs has gotten easier.

Curative CTO Isaac Turner singled out one vendor in a November 10, 2026 claude.com article: "Anthropic especially has been very good about getting HIPAA-compliant versions of the latest services out very quickly." He tied that speed to Curative's own pace, adding, "We've been able to onboard these new technologies very quickly despite it being regulated." The assessment is Turner's, drawn from Curative's experience.